# Design note: server-to-server access over MCP with signed JWT assertions

**Context.** A Python worker calls tools on our Model Context Protocol (MCP) server. No end user takes part, so we adopt the OAuth Client Credentials extension, in which the worker obtains an access token from the authorization server under its own identity.

**Client side.** The worker uses the official MCP Python SDK with a private key. `SignedJWTParameters` and `PrivateKeyJWTOAuthProvider` are both imported from `mcp.client.auth.extensions.client_credentials`. `InMemoryTokenStorage` is our own token storage class.

```python
from pathlib import Path

from mcp.client.auth.extensions.client_credentials import (
    PrivateKeyJWTOAuthProvider,
    SignedJWTParameters,
)

jwt_params = SignedJWTParameters(
    issuer="my-service",
    subject="my-service",
    signing_key=Path("private_key.pem").read_text(),
    signing_algorithm="RS256",
    lifetime_seconds=300,
)

provider = PrivateKeyJWTOAuthProvider(
    server_url="https://mcp.example.com/mcp",
    storage=InMemoryTokenStorage(),
    client_id="my-service",
    assertion_provider=jwt_params.create_assertion_provider(),
    scope="read write",
    issuer="https://auth.example.com",
)
```

The JWT parameters carry the client ID as both issuer and subject, the signing key, the algorithm and a lifetime of 300 seconds. Calling `create_assertion_provider()` on them produces the value for `assertion_provider`.

**Server side, required.** Accepting client credentials tokens commits the server to two checks:

1. Every request has its access token validated, together with the token's audience.
2. The token must include the scopes that the requested operation requires. The worker asks for `read write`, but the server still checks the token's scopes against each operation.

**Server side, optional.** The extension does not require a server to advertise support, but it recommends doing so for discoverability, and we will. The entry `"io.modelcontextprotocol/oauth-client-credentials": {}` goes under `result.capabilities.extensions` in the response to `server/discover`.

**Constraint on future clients.** Support for this extension varies from one MCP client to another, and extensions are opt-in and never active by default. Any additional client has to be checked for support before we plan on connecting it this way.